**Seeing which Zoom recordings exist for a user and date range**

Looking up recordings for a particular user over a span of days is handled on the Zoom MCP server by passing a `userId`, a `from` date, a `to` date, and a `page_size`. The partner-built Zoom plugin's zoom-mcp skill demonstrates this for March 1 to March 6, 2026, with the user given as "me" and a page size of 50. The tool it calls is `recordings_list`.

```text
recordings_list
  userId: "me"
  from: "2026-03-01"
  to: "2026-03-06"
  page_size: 50
```